**Sequential steps as the basis of a Skill workflow**

Sequential steps are the recommended way to present a complex operation in an Agent Skill, the instruction files that Claude follows for a given task. The author breaks the operation into clear stages and puts them in order. In a PDF form filling Skill, for instance, the stages are analyzing the form, creating a field mapping, validating the mapping, filling the form and verifying the output. Steps that are this clear prevent Claude from skipping critical validation.